To check what prompt caching did on a Claude API request, look at the usage reported in the response. A write to the cache, which happens on the first request, is counted in `cache_creation_input_tokens`. A read on a later request is counted in `cache_read_input_tokens`, and it matches the number of tokens originally written. After an edit to the cached content, expect cache creation tokens to show up again.